**Reading your Anthropic organization's info from code**

A script that needs details about the Anthropic organization it is managing uses the Claude Admin API. With a Python SDK client named `client`, one call fetches them:

```python
org = client.beta.organization.retrieve()
```

The other Admin API operations hang off that same `client.beta.organization` accessor, available in SDK releases dated August 26, 2026 or later. Porting Python admin code to another SDK language is mostly respelling, because every operation has the same shape in each one. Go, as one example, gets the organization info through `Organization.Get(ctx)` under `client.Beta`.